**Halfway through a task in Slack, Claude posted "I hit an authentication error and couldn't finish this turn." What happened, and did we lose everything?**

Your work is still there. In Claude Tag, that thread message means Claude's own request failed an authentication check partway through the turn. Claude stopped at that point and kept the work done so far.

Usually the cause is temporary. A GitHub rate limit on the session's requests is one example, and a retry a few minutes later clears it: mention Claude in the same thread and the session continues from where it stopped. A message that keeps repeating suggests something else, most likely that the session can't reach a repository it needs, so check the channel's repository access in that case.